**Is Claude Managed Agents limited to the newest flagship model, or can I pick something else?**

You have twenty model IDs to choose from in the Claude Managed Agents beta (header `managed-agents-2026-04-01`), spread over five families:

- Fable: `claude-fable-5-2`, `claude-fable-5-1`, `claude-fable-5`
- Mythos: `claude-mythos-5-2`, `claude-mythos-5-1`, `claude-mythos-5`, `claude-mythos-preview`
- Opus: `claude-opus-5-6`, `claude-opus-5-5`, `claude-opus-5`, `claude-opus-4-8`, `claude-opus-4-7`, `claude-opus-4-6`, `claude-opus-4-5-20251101`
- Sonnet: `claude-sonnet-5-6`, `claude-sonnet-5-5`, `claude-sonnet-5`, `claude-sonnet-4-6`
- Haiku: `claude-haiku-5-5`, `claude-haiku-4-5-20251001`

So support is not confined to one model or one generation. Two of the IDs carry a date suffix, `claude-opus-4-5-20251101` and `claude-haiku-4-5-20251001`, while the other eighteen have none.